**Comparison: what month-end-prep asks for when data cannot come from a connector**

Anthropic's Small Business plugin includes month-end-prep, a skill that reconciles a ledger against payment processor settlements. When a connector is missing, the skill tells Claude to ask for exports, and the request differs by system.

| System | Request | Reason or caveat |
|---|---|---|
| QuickBooks, not connected | Two separate exports: Profit & Loss, and Transaction Detail by Account | One file will not carry both |
| Xero, not connected | Profit and Loss, Account Transactions with all accounts selected, and the unreconciled line count | The count is on the bank reconciliation screen and in no export |
| NetSuite or MYOB, not connected | The month's P&L and transaction detail, as two exports | MYOB holds no bank balances, so a statement supplies the bank side |
| Zoho Books, connected | Profit and Loss export and a bank statement | The connector has no report endpoint and no bank-transaction feed |
| Zoho Books, not connected | The same, plus the Account Transactions export | |
| Payment processor, not connected | Settlement CSV from the processor's website | It must include the fee column |

Wording matters for QuickBooks: a request for "a QB export" brings back one of the two reports and forces a second round trip.

Zoho Books needs exports even with a working connection. In that case the connector still provides the register and the uncategorised count.

The fee column is required because the net-to-net match in Step 3 can't be done from gross amounts alone. A connected processor that returns zero payouts for the period is handled as a data gap and not a clean zero. Claude is to say that the connector returned nothing, ask for the same CSV, and name the gap in the report instead of reconciling against an empty set.